Admins can cap spending on Claude Tag (Claude in Slack) at two levels: across the organization, or for an individual channel. Reaching either cap produces identical text in the thread: "You've reached a Claude Tag spend limit. A Claude.ai organization owner can raise it in Claude.ai admin settings. Once the limit is raised, mention me to retry." Someone reading it knows that an admin-set spend limit stopped the work, but not whether it was the channel's or the organization's.